Three labels are attached to each adverse event in protocols drafted by Anthropic's clinical-trial-protocol skill: a Lowest Level Term (LLT), a Preferred Term (PT) and, for analysis purposes, a System Organ Class (SOC). No adverse event is exempt from this coding. The labels come from the Medical Dictionary for Regulatory Activities (MedDRA), whose version is left for the protocol to specify, with 25.1 shown as a sample value.